**`prefix_mismatch_behavior` on Claude Fable 5.1, Opus 5.5, Sonnet 5.5 and Haiku 5.5**

`prefix_mismatch_behavior` is the request field that opts a request in to enforcement of the preserved-thinking check, which matches replayed `thinking` blocks to their conversation. On Claude Fable 5.1, Claude Opus 5.5, Claude Sonnet 5.5 and Claude Haiku 5.5, leaving it unset makes the outcome uncertain: a failing request might or might not get a 400, and one result promises nothing about later requests. Go append-only (never change content already sent) or set the field. Otherwise, handle both cases.